**I already have a `compact_20260112` edit in `ContextManagement`. I added a `CompactBeforeNextTurn()` call on top, figuring the two would coexist, and now `NextMessage()` errors. Why?**

The two don't work together in the Anthropic Go SDK's tool runner. `CompactBeforeNextTurn()`, which belongs to the `compact-2026-09-04` beta, schedules a request that summarizes the conversation and replaces the message history. As long as `ContextManagement` holds a compaction edit (`compact_20260112`), the runner doesn't send that scheduled request. Your next `NextMessage()` call returns an error instead, and `NextStreaming()` does the same on the streaming runner.

The pending compaction is also dropped when that error occurs, so it won't run on a later turn. To compact on demand, take the `compact_20260112` edit out of `ContextManagement` and then call `CompactBeforeNextTurn()` again.